Consulting an advisor model, passing tasks to subagents and handing work off in dynamic workflows are all configured through one optional agent field in the Claude Managed Agents beta. That field is `multiagent`, and the advisor part is optional. A developer who doesn't want dynamic workflows should watch which type is in use, because they must be disabled explicitly under the type `multiagent_20261001`.